**What to tell the other person before Claude translates**

*I'm going to use Claude's live translation with my partner's grandmother this weekend. Should I explain anything to her first, or just hit the button and go?*

Explain two things before you tap "Start": that AI is doing the translating, and that the conversation will be saved as text in your chats. After that, set the phone between you and begin.

Claude does show each of you a short notice, in your own language, that it is an AI translating the conversation, but that appears after you tap "Start." Telling her yourself comes first. Live translation, the shared-phone interpreting feature, is in beta on Pro, Max, and Ultra plans for Claude for iOS (iPhone only) and Claude for Android.